# Questions and answers: deploying the self-hosted Agent Proxy to Kubernetes

These answers apply to Claude Code's self-hosted Agent Proxy, which is in public beta.

**How do I build the image on the current Claude Code release?**

In the folder that holds the proxy's `Dockerfile`, pass the `latest` channel's version as a build argument:

```bash
docker build --pull --no-cache --platform linux/amd64 \
  --build-arg CLAUDE_CODE_VERSION="$(curl -fsSL https://downloads.claude.ai/claude-code-releases/latest)" \
  -t <your-registry>/agent-proxy:latest .
```

Arm nodes need `linux/arm64` here and `linux-arm64` in the Dockerfile's download URL. Run `docker push` next. The last line of its output has the `sha256:` digest that the Deployment manifest needs.

**When can I upload the certificate files?**

Wait until you've confirmed two conditions. Apart from the cluster's own controllers and administrators, nothing else can read the proxy's secrets, and nothing else can change the proxy. Then work from the folder that the certificate authority (CA) script's `DEST` variable named:

```bash
kubectl --context '<context>' -n agent-proxy create secret generic agent-proxy-ca --from-file=interception-ca.pem
kubectl --context '<context>' -n agent-proxy create secret generic agent-proxy-tls --from-file=tls.crt --from-file=tls.key
```

**Which local files stay afterward?**

The `.crt` files stay. Remove `interception-ca.pem` and `tls.key` as soon as both Secrets exist.

**Does the Service need `publishNotReadyAddresses`?**

That depends on the replica count when `/readyz` is the readiness probe. A single replica needs the field set to `true`, as in this Service spec:

```yaml
spec:
  type: ClusterIP
  publishNotReadyAddresses: true
  selector:
    app: agent-proxy
  ports:
    - port: 8443
```

If you run several replicas, omit the field.